In `/claude-api build-eval`, committing an eval takes three actions after the user has chosen to keep it: staging the files, writing the `.gitignore` lines and making the commit. The commit carries a message that names the flow (the `<flow>` in `.claude/hillclimb/<flow>/`) and the baseline score, which is the result of the full baseline run of the Claude app against the model the user cares about.